**"Yes, but ask again next time" in Claude Code auto mode**

"Yes, but ask again next time" is an answer that Claude Code 2.1.284 (September 28, 2026) added to a prompt in auto mode, one of Claude Code's permission modes. The prompt appears before a read outside the session's working directories. Picking this answer allowed that single read to go ahead while keeping the prompt in place for later reads outside those directories.